Sample naming and docs naming differ for Zoom Virtual Agent: a developer will see `Virtual Assistant` or `LiveSDK` in samples but `Virtual Agent` in the docs. Validating one set of names against the other is a listed task in the Zoom plugin from Anthropic's anthropics/knowledge-work-plugins repository. It falls under the "Drift Check" step that closes the plugin's Virtual Agent 5-Minute Runbook.